The key that powers a travel booking site's chat assistant works every day, so a new hire reused it for an internal admin report built on Anthropic's Compliance API. Every call failed authentication, and he now worries that the failed calls drained the quota other teams share.

A Claude API key is the wrong type for the `/v1/compliance/*` endpoints. They need a Compliance Access Key or an Admin API key, and swapping in one of those is the fix. The quota is intact. Requests that fail authentication, whether the key is missing, unrecognized or a Claude API key, are rejected before the rate limiter and consume nothing. A valid key that lacks an endpoint's required scope is a separate case: it uses one quota unit before its 403, except on Security posture.